When a tool is slow and you want to reply to Claude's call immediately with `status: "running"`, plan on hand-writing the agentic loop, meaning your own code calls the Claude API and returns tool results. This pattern is called async tools. It falls outside what the beta tool runner in the Claude SDKs supports, so the runner can't drive such an agent.